`fetch_svid` is the `JwtSource` method, in the third-party Python `spiffe` package, that returns a JWT-SVID, the short-lived identity token from Idira Secure Workload Access (SWA). Its `audience` argument takes a set of strings, and the `.token` attribute of the result is what a token provider function returns to the Anthropic Python SDK for Workload Identity Federation. Creating `JwtSource()` connects to the SWA Agent socket given in `SPIFFE_ENDPOINT_SOCKET`. Install the package with `pip install spiffe`.

```python
from spiffe import JwtSource

jwt_source = JwtSource()


def fetch_jwt_svid() -> str:
    return jwt_source.fetch_svid(audience={"https://api.anthropic.com"}).token
```